Repeat calls to `POST /v1/organizations/users/{user_id}/sign_out` (Admin API, beta, Claude Enterprise) do no damage. A call that finds nothing left to end still returns 200. A later call ends any session, trusted device, or OAuth token that the member has acquired since the first one. When the response is 503, a service that the request needs is temporarily unavailable; whatever was already ended remains ended, and sending the request again ends the rest.